A team building a log-analysis tool belongs to an organization that is verified to use Claude Mythos, and its developer must fill in a lookup table of model names and size limits before splitting large log bundles into pieces. On the Claude API, the current Mythos models are called by these aliases (short model identifiers):

| Model | Alias | Context window | Max output |
|---|---|---|---|
| Claude Mythos 5.2 | `claude-mythos-5-2` | 1M tokens | 128K tokens |
| Claude Mythos 5.1 | `claude-mythos-5-1` | 1M tokens | 128K tokens |
| Claude Mythos 5 | `claude-mythos-5` | 1M tokens | 128K tokens |

Because the limits match across all three versions, one splitting rule covers them. The developer should copy the strings exactly, since an incorrect model ID causes an API error. These models are available to verified organizations only, so the table applies to his team because of that verification.